**Running your own Claude Code plugin marketplace for a team**

*Our plugin lives in a private repo. I assumed a marketplace has to be public, so we're stuck passing folders around, right?*

No, a private repository works. To distribute a Claude Code plugin through your own marketplace, you need a git repository or another host containing a `.claude-plugin/marketplace.json` file that lists the plugin. Anyone who can reach that repository can install from it, so a private one that your team can clone serves your team.

Compared with passing folders around, your teammates gain two things: they install the plugin by name, and they update it with a command. Be aware that automatic updates are off on this route. Auto-update, which fetches new versions in the background, is a per-marketplace setting on each user's side.